# Worked example: invites, users and workspace members with the Anthropic TypeScript SDK

An administrator is scripting how a new colleague is handled in an organization. Three resources of the Anthropic TypeScript SDK are involved: organization invites, organization users, and workspace members (users recorded under a particular workspace).

She first looks for `client.organization.users.create` and finds that users have no create method. Invites do have one, so she checks the existing invites and creates another:

```ts
await client.organization.invites.list({ ...listParams });
await client.organization.invites.create({ ...inviteParams });
```

The `...Params` variables stand for each method's params object. The first call is GET /v1/organizations/invites and yields an `OrganizationInvitesPage`. The second is POST /v1/organizations/invites and yields an `OrganizationInvite`.

Later she reads the invite with `client.organization.invites.retrieve(inviteID)`, a GET on /v1/organizations/invites/{invite_id} that returns an `OrganizationInvite`. Invites offer no update method, so when she spots a mistake she calls `client.organization.invites.delete(inviteID)`, which sends DELETE to the same path and returns `InviteDeleteResponse`, and then creates a fresh invite.

For people who are organization users, she works with `client.organization.users`. `list({ ...params })` sends GET /v1/organizations/users and returns `OrganizationUsersPage`. On /v1/organizations/users/{user_id}, `retrieve(userID)` is a GET and `update(userID, { ...params })` is a POST, each returning `OrganizationUser`.

To add a member to a workspace, she calls `client.organization.workspaces.members.add(workspaceID, { ...params })`, a POST to /v1/organizations/workspaces/{workspace_id}/members that returns `WorkspaceMember`. She confirms it with `members.list(workspaceID, { ...params })`, the GET on that path, which returns `WorkspaceMembersPage`.

Her offboarding branch uses `client.organization.users.remove(userID)`, not `delete`. It sends DELETE /v1/organizations/users/{user_id} and returns `UserRemoveResponse`.